`-v` is the one option to keep off `docker compose down` while upgrading self-hosted Claude Managed Agents on Docker Compose, because it deletes your database. Stop the old stack with the plain form:

```bash
docker compose down
```

The risk isn't limited to one location. The old release's Compose directory and the new release's Compose directory control the same stack, so running `docker compose down -v` from either of them removes the database.